A technician at a stopped machine needs a deep look at what is wrong with that one asset now. A maintenance manager with a budget needs something different: every asset ranked by how much it has hurt the plant over time. The Claude for Manufacturing plugin serves both readers from its breakdown-diagnosis skill. Normal mode answers the technician, and a batch mode answers the manager. That batch mode, which lives inside the skill instead of standing as its own report, is called the bad actor ranking.